**Worked example: scoping an eval for a scheduling agent built on Claude**

A team's Claude app has a ticket classifier, a thread summarizer and an agent that schedules meetings. They are about to rewrite the agent's prompt, so a developer using the claude-api skill runs:

```
/claude-api build-eval the meeting scheduling agent
```

The text after the command is taken as the feature to measure, and the developer only has to confirm it. The classifier and summarizer stay out of this eval. They need different inputs and different grading, and each eval covers a single flow.

Next the team lists what a request to the agent contains. Along with the user's message there is a user profile and summarized memory of past conversations. Every eval case therefore holds all three items, since a case must carry whatever the agent's entry point (the function that takes the request and produces the result) really consumes. Other apps might need a PDF, a conversation prefix or a docker image path instead.

The agent reads availability from a database. That is live external state, and an eval that depends on it needs fixtures or a test instance to be reproducible. The team checks right away and finds a test instance, so the lookups run for real.

The agent also sends invitation emails, a real-world side effect that this team cannot trigger safely during test runs. They stub that tool, meaning they replace it with a stand-in, and have it return a canned result. Because no email is delivered, the grader examines the model's call to the email tool and its response text in place of the downstream effect.